**Someone told me GitLab employees passed their Claude conversations around to each other. Is that accurate, and did it matter?**

That's accurate. Anthropic's GitLab case study says the ability to share specific chats fostered a collaborative environment around AI use, with team members eager to show colleagues their experiences and discoveries. Taylor McCaslin, GitLab's product lead for AI and ML tech, described it: "There's a variety of people sharing links to chats to show the cool things they've done. The collaboration aspect is very powerful." Improved collaboration and skill sharing across teams was also among the gains GitLab reported from its initial Claude for Work pilot.